The earnings-preview skill is a file of instructions for Claude that ships inside the earnings-reviewer agent plugin in Anthropic's anthropics/financial-services GitHub repository, at `plugins/agent-plugins/earnings-reviewer/skills/earnings-preview/SKILL.md`. It builds pre-earnings analysis made of estimate models, scenario frameworks and key metrics to watch. Its intended moment of use is before a company reports quarterly earnings, when an analyst wants to prepare positioning notes, set up bull and bear scenarios, and identify what will move the stock. Like the rest of the repository, it drafts work product for review by a qualified professional and does not make investment recommendations.